**Header-based routing across web frameworks in SEP-2243**

Header-based routing dispatches MCP requests on HTTP headers such as `Mcp-Method`. SEP-2243, a Model Context Protocol proposal created 2026-02-04 for Streamable HTTP, rated the effort by framework:

- Flask (Python) requires middleware or decorators to extract headers before routing.
- Django (Python) requires custom middleware.
- Express (Node.js) is easy via `req.headers` but requires custom routing logic.
- Go (net/http) is easy via `r.Header.Get()`.
- ASP.NET Core is easy via the `[FromHeader]` attribute.

The SEP is Final and historical; the current specification is authoritative.